**Q: I saw "Productive" among the Claude marketplace listings and have never heard of it. What kind of product is it?**

Productive's listing on the Claude marketplace describes it as an agency management platform. In the listing's words, it "connects sales, projects, resourcing, time tracking, budgeting, and invoicing in one place." That description is Productive's own account of its product, and it names six areas: sales, projects, resourcing, time tracking, budgeting and invoicing. What appears on the marketplace is the Productive connector, which gives Claude access to a user's Productive workspace so that those areas can be worked on from a chat with Claude.